An acquirer has to pay the equity purchase price, refinance the target's debt, and cover both transaction fees and financing fees. The money can come from new debt, from cash on hand or from newly issued equity. Setting those four outflows beside those three inflows, with a total under each, gives the sources and uses table that the merger-model skill specifies in Anthropic's GitHub repository anthropics/financial-services.